An application sometimes needs Claude to answer with information that lives outside the model, for example live weather readings held by an external service. Something has to connect Claude to that outside source, since its default knowledge stops at its training data. The connection is made with tools, and working with them is called tool use. Developers building on Claude with Amazon Bedrock use tools as the bridge between the model and external data sources, so that outside information reaches Claude during an exchange with their server.